**Why do the example MCP tools have names like `slack_send_message`? Wouldn't `send_message` be cleaner?**

The longer name is deliberate. The best practices reference in Anthropic's mcp-builder skill (anthropics/skills on GitHub) recommends snake_case tool names in the format `{service}_{action}_{resource}`. The leading service prefix exists because your MCP server may be used alongside other MCP servers, so you should anticipate that when naming. It gives two contrasts: `slack_send_message` instead of just `send_message`, and `github_create_issue` instead of just `create_issue`. In the second one, `github` is the service, `create` the action and `issue` the resource.